"How do we get started?" was the question Anthropic's authors said they heard most often from technical and business leaders about an AI-native software development lifecycle (SDLC). For the final state, they still pointed readers to the AI-native SDLC playbook and the free Claude Academy course. Two developments prompted further guidance: work with more teams that varied in maturity, tech debt, budget and organizational structure, and the launch of Claude Ship along with significant updates to Claude Security. The resulting article, published December 17, 2026, is "The path to an AI-native SDLC".